Starting from an empty repository, a developer is designing the conversation store for a museum's audio-guide chat on Claude Fable 5.2. The draft design saves only the visible text of each reply, sorts messages by exhibit, and rebuilds the instructions for each gallery.

All three choices risk a 400 error from the prefix check, which on Claude Fable 5.2 and Claude Mythos 5.2 tests whether anything before a thinking block has changed since the model wrote it. Code that builds its own Claude API requests should follow these rules:

- Only add to `messages`. Never change, reorder, or remove an earlier message.
- Keep `system` and `tools` the same for the whole conversation.
- Send each assistant turn back exactly as the API returned it, with every block in the same order.

The store should therefore save complete assistant turns in their original sequence and fix `system` and `tools` when a conversation begins.